**Q: I'm new to the Model Context Protocol. What can an MCP server actually offer to an app like Claude for Desktop? Is it only functions?**

Functions are one of three main capability types that a Model Context Protocol (MCP) server can provide:

1. **Resources** are file-like data that clients can read, such as API responses or file contents.
2. **Tools** are functions that the LLM can call, with user approval.
3. **Prompts** are pre-written templates that help users accomplish specific tasks.

Each type serves a different party: clients read resources, the language model calls tools, and prompts help the user with a task. A weather lookup such as `get_forecast`, which the model invokes, is a tool. The contents of a file exposed for reading would be a resource.